**A spreadsheet goes in, a summary comes out**

Say a client wants an agent to summarize a spreadsheet on self-hosted Claude Managed Agents, using the preview Files API with sandbox copying active. The client attaches the spreadsheet as a session resource, and the agent sees it as a read-only file under `/mnt/session/uploads`. For the summary to be downloadable, the agent has to save it in the directory that the server has already told it about: `/mnt/session/outputs`.